Two paths lead to access, depending on where your organization stands. If a Claude Console organization that you are a member of has been granted it already, go to platform.claude.com, sign in, and change over to that organization. If none of your organizations has it, get in touch with your Anthropic account team and ask. These are the routes into self-hosted Claude Managed Agents.